During a code review, a graphics programmer used to game engines asks why the video frames in his company's Linux client don't arrive as ordinary red, green and blue pixels, which would spare him a conversion step.

The Zoom Video SDK delivers raw video as YUV420, a format that separates brightness (the Y plane) from color (the U and V planes). The Zoom plugin's Linux Video SDK guide offers three reasons for it. The first is efficiency: YUV420 takes 12 bits per pixel, against 24 for RGB. The second is that it is standard, being used by video codecs such as H.264, VP8 and VP9. The third concerns human vision, which is less sensitive to color than to brightness. The programmer still converts to RGB before display, since most UI frameworks expect RGB or RGBA.